The security team at a commercial bakery offers a shortcut: hang an intermediate signer off the company root, or reuse the one that already signs the intranet. The request came from a developer whose recipe-costing assistant runs over a Claude Enterprise MCP tunnel with a server certificate that the bakery supplied, and whose certificate authority (CA) is due for replacement.

Neither shortcut matches the procedure. In your certificate system, create a self-signed root CA that meets all of the tunnel's CA certificate requirements, and dedicate it to the tunnel. Save its certificate as `ca.crt` in a new directory. The new file is needed again soon: an Owner helps add the CA to the tunnel, and the new `ca.crt` checks the server certificate that you then renew on every install.